An agency's web developer needs a Claude Code agent that checks new work against the project's house rules, and she would rather adapt existing wording than invent it.

The template library in "Agent Triggering: Best Practices", a reference in the agent-development skill of Anthropic's plugin-dev plugin, includes a code review agent for reviewing code for adherence to project guidelines and best practices. The template pairs a `description:` line, which the harness uses to decide when to dispatch, with three scenarios for the agent body that she can copy and adjust:

```markdown
## When to invoke

- **User-requested review after a feature lands.** The user has implemented a feature and asks whether the result looks good. Review the recent diff and report findings.
- **Proactive review of newly-written code.** The assistant has just authored new code in response to a user request. Run a self-review before declaring the task done.
- **Pre-PR sanity check.** The user signals readiness to open a pull request. Review the full diff first.
```